Thin grey lines around every box are what a bookkeeper wants in the expense summary that her script writes to Word. Her question is whether to attach the lines to the whole table or to each box.

The docx skill tutorial `docx-js.md`, in the resume-generator demo of anthropics/claude-agent-sdk-demos, says to apply borders to individual `TableCell` elements, not to the `Table` itself. Its example for the `docx` JavaScript library defines one border, assigns it to all four sides, and passes the resulting object as each cell's `borders`:

```javascript
const tableBorder = { style: BorderStyle.SINGLE, size: 1, color: "CCCCCC" };
const cellBorders = { top: tableBorder, bottom: tableBorder, left: tableBorder, right: tableBorder };

new TableCell({
  borders: cellBorders,
  width: { size: 4680, type: WidthType.DXA },
  children: [new Paragraph({ children: [new TextRun("Regular data")] })]
})
```

The border is written once, and every header and data cell in the summary reuses `cellBorders`.